A regional airline already stores retained Claude data for its own Anthropic organization in one Google Cloud project. It now buys a crew-handbook assistant from a vendor and offers to add one more bucket to that project for the vendor to use.

Enterprise Frontier Safeguards (EFS, in beta) on Claude Models on Google Cloud (Google managed) doesn't allow that arrangement. A Google Cloud project can hold EFS buckets for only one organization. A bucket that the vendor sets on the airline's user profile through the beta data controls API counts as the vendor's, even though the airline holds it. The airline's own organization is therefore a different organization. Whenever another organization, whether the end customer's own or another platform's, has had EFS buckets in the project in the last 33 days, the end customer needs a separate project. The vendor should have the airline use one.